**The "Earlier than R" rule for promoted MCP extensions**

"Earlier than R" is the SEP-3392 (created 2026-09-25) rule for requests that declare a protocol revision older than R, the released core revision that absorbed a Model Context Protocol extension. For such requests the extension applies as its final revision defines it. A client that still supports earlier revisions SHOULD keep advertising the extension identifier, so that a server without R support can fall back to the extension behavior. A peer stops advertising once it no longer supports any revision earlier than R; there is no separate sunset period.